**Q: Why is my folder `Client Site` missing when I type `@` in agent view? What decides which directories appear?**

The space is the cause: Claude Code's agent view (`claude agents`, research preview) doesn't list a directory whose name contains a space. Typing `@` in the dispatch input offers three kinds of target directory:

* Git repositories one level below the directory you launched from
* Registered git worktrees of the launch repository that live inside its directory tree, such as those Claude creates under `.claude/worktrees/`, each labeled with its checked-out branch
* Any directory that already has a session in the list

To run a session in `Client Site`, open `claude agents` inside it, or `cd` there and run `claude --bg "<prompt>"`.